**How to put an RBAC Group membership under Terraform with the Anthropic provider**

These steps use the Anthropic Terraform provider, which is in public beta and may introduce breaking changes. Running `terraform init` installs it from the Terraform Registry for any configuration that uses `source = "anthropics/anthropic"`, the only official source address. The resource that manages one User's membership in one RBAC Group is `anthropic_rbac_group_member`.

**1. Write the resource block.** Two String arguments must be supplied: the group's ID in `rbac_group_id` and the User's ID in `user_id`. The provider's documented example looks like this:

```terraform
resource "anthropic_rbac_group_member" "example_rbac_group_member" {
  rbac_group_id = anthropic_rbac_group.example_rbac_group.id
  user_id       = "user_01WxYzAbCdEfGhJkMnPqRsTu"
}
```

The two lines get their values differently. The group ID is a reference to the `id` of an `anthropic_rbac_group` resource named `example_rbac_group`. The User ID is typed in as a literal string, here a sample value that begins with `user_`.

**2. Import the membership if it already exists.** When the User already belongs to the group, the `terraform import` command can bring that membership into the resource. The command takes the resource address followed by a composite ID, made of the group ID, a slash and the User ID:

```shell
terraform import anthropic_rbac_group_member.example_rbac_group_member '<rbac_group_id>/<user_id>'
```

Replace each placeholder with the real ID, and keep the order shown, with the group first and the User second. The address `anthropic_rbac_group_member.example_rbac_group_member` is the resource type and name from the block in step 1.